**I always assumed I had to set up an app and mention it by name before Claude would bring it up. Can it point me to one I've never connected?**

It can. Claude can suggest a connector (an MCP server for an app or service) when your request needs one, whether or not you've connected it, and you usually don't have to name it. Ask Claude to find a trail to hike this weekend, for example, and it can suggest a connector for a trail-finding app.

Two exceptions matter. For shopping, you do need to name the connector. And in chat on Team and Enterprise plans, Claude's suggestions come only from the connectors your organization has added.